A defined term such as "automated decision-making" in a vendor's AI contract could be broad enough to capture the very uses a customer has planned. For that reason, a review of the vendor's prohibitions should set them against what the customer really intends to do with the tool and should look at the definitions too. This is the use restrictions check that Claude is given in vendor-ai-review, a skill in the ai-governance-legal plugin of Anthropic's claude-for-legal repository.